Tomás, an Owner on a Team plan, is building one Claude Code cloud setup for all his analysts. He wants its sessions to reach a few named sites rather than the whole internet.

The setting he needs is network access on a shared environment, meaning a cloud environment that an Owner offers to every member on a Team or Enterprise plan. At **Organization settings > Cloud environments**, he adds or edits the shared environment, selects **Limited**, and lists the domains he allows, one per line.

Organizations that have the unified HIPAA configuration applied take a different route. In that case, domains allowed under **Allow network egress** don't carry over to shared environments. Such an organization has to follow the separate procedure for allowing a domain in a shared environment, so a domain approved for egress shouldn't be assumed to work there.